**Catching typos before sending a Claude Code prompt**

If you want typos marked as you write a prompt, Claude Code can underline them in the input box. Don't expect underlines in your files or in what Claude writes back, since neither is examined. Nothing gets checked in screen reader mode either, nor while you use voice dictation, search history with `Ctrl+R`, or have the input box in shell mode. This as-you-type spell checking stays off until you enable it through the `spellcheck` setting.